A wedding photographer uses Claude almost entirely on her iPhone. She has been copying chats one at a time into a notes app and has searched the phone's menus for a quicker way to save everything at once.

The faster route is a Claude data export, which delivers her user information and chat history together. She won't find it on the phone, because an export can't be run from Claude for iOS or Claude for Android. As an individual user on a Free, Pro, Max, or Ultra plan, she starts it from the Claude web app or Claude Desktop:

1. Open Settings > Privacy.
2. Click "Export data".

Once the export has been processed, Claude sends a download link to the email address associated with her account.